**When the list of allowed Claude organizations won't fit on one header line**

Some proxy platforms cannot fit a long list of organization UUIDs in a single header. Up to 500 UUIDs in total can be spread over as many as 10 lines. A three-line split looks like this:

```
anthropic-allowed-org-ids: <org-uuid>,<org-uuid>,...;n=3
anthropic-allowed-org-ids1: <org-uuid>,<org-uuid>,...
anthropic-allowed-org-ids2: <org-uuid>,<org-uuid>,...
```

The `;n=3` suffix counts every line, the base header included, so numbering stops one below it. These numbered lines are the continuation headers of Tenant Restrictions, Claude's network access control for Enterprise plans and Console organizations.